**Showing and hiding a shared screen in a Zoom Video SDK web app**

Displaying a participant's shared screen in the Zoom Video SDK for Web means awaiting `stream.attachShareView(userId)` and adding the element it returns to a container on the page. Once sharing ends, the app awaits `stream.detachShareView(userId)` and hides the share view. The choice depends on whether `state` equals `'Active'`. Both `state` and `userId` come from `active-share-change`, the event the Zoom plugin's guide uses for the start and stop of sharing.

```javascript
// state === 'Active'
const element = await stream.attachShareView(userId);
document.getElementById('share-container').appendChild(element);
showShareView();

// any other state
await stream.detachShareView(userId);
hideShareView();
```